**We're looking at models for legal drafting and I'm curious what Solve Intelligence liked about Claude in particular. Was it just raw accuracy?**

Angel Wang, Partnerships Lead at the patent AI company Solve Intelligence, pointed to two qualities in Anthropic's case study. The first was performance: in Wang's words, Claude "has consistently performed well across multiple tasks, particularly on long-context, reasoning-heavy requirements." The second was about tone and calibration. Wang said the company finds that Claude "tends to be appropriately measured rather than overconfident or making promises it cannot substantiate," and added that this is important when building trust in high-stakes patent work. Both observations are Solve Intelligence's own assessment, made after it tested candidate models on real patent work with known answers.